"I keep noticing only afterward that my session moved to another model," says Hana, who writes parsers for a network-monitoring product. She would rather reword a message than have Claude Code re-run it elsewhere whenever a safety classifier flags it.

Claude Code can ask her first. She runs `/config`, selects **Switch models when a message is flagged**, and chooses **Ask each time**. Setting `switchModelsOnFlag` to `false` in her settings file has the same effect:

```json
{
  "switchModelsOnFlag": false
}
```

From then on, Claude Code pauses at a flagged request that would switch models and gives her two options: switch to the fallback model, or edit the prompt and retry. The pause doesn't appear when the flagged category has no fallback model, in non-interactive mode and SDK integrations that can't show the prompt, or in subagents that Claude starts with the Agent tool.